Three things are established about a learner before any Coursera content is searched for: what subject they want and how it relates to their role, how familiar they already are with it, and what format they like to learn in. Familiarity is expressed on a scale whose ends are "brand new" and "solid, want more". These three quick questions form the diagnosis step, the first step of the Learn with Coursera plugin listed in the Claude plugin marketplace.